1Password for Claude supports two kinds of 1Password items: logins and one-time codes (TOTP). Other item types are not supported, and credit cards and identities are examples of what falls outside its scope. The integration is in beta for paid Claude plans and is used with Claude Desktop on macOS and Claude in Chrome for browser tasks that need a sign-in.